**Q: Anthropic's case study on cubic has a "60x faster" figure. Sixty times faster at what, exactly?**

The figure refers to the feedback cycle on code review. According to Anthropic's customer case study on cubic, the Claude-powered code review platform delivered a first review in 2 minutes instead of 2 hours. Two hours is 120 minutes, so a 2-minute first review works out to a 60x faster feedback cycle. The number measures how soon the first review arrives. The same case study gives a separate figure for shipping speed, reporting that teams shipped code 28% faster after two weeks of using cubic.